Base44 captured more than 10% of the AI-powered app builder market within four months, from June to October 2025, according to Anthropic's case study on the company. The platform converts natural language descriptions into functional applications for people who don't write code, and the case study describes Claude as the creative center that maintains consistent quality at scale on Base44.